Atlan's AEO Skills plugin in the Claude marketplace includes six skills for answer engine optimization (AEO). They are `aeo-audit`, `ai-citation-tracker`, `ai-crawler-check`, `ai-visibility-setup`, `daily-ai-visibility-report` and `weekly-ai-visibility-report`. In the same order, they audit one page, track citations and brand mentions, check robots.txt for AI crawlers, set up visibility tracking, and produce a daily and a weekly report.